**Q: My team's Asana project is split into sections, and I'd love to script creating a new one and dropping a task into it. Which calls do I need?**

The asana-api skill's endpoint reference in anthropics/claude-tag-plugins lists these Asana REST API calls. Create the section with `POST /projects/{project_gid}/sections`, sending `name` and optionally `insert_before` or `insert_after` in the body `data`. Then move the task in with `POST /sections/{section_gid}/addTask`, whose body takes `task` and the same optional `insert_before`/`insert_after` fields:

```json
{"data": {"task": "TASK_GID"}}
```

To see what exists, `GET /projects/{project_gid}/sections` lists sections in board/list order. A single section at `/sections/{section_gid}` supports `GET` to read it, `PUT` to rename it and `DELETE` to remove it.